A release manager at a game studio, Amara, runs her build pipelines on GitHub Actions and wants Anthropic to accept the identity tokens those pipelines receive. She has two blanks to fill in and is unsure what address and label to use.

The fit is workload identity federation, set up through the beta Claude API endpoint Create Federation Issuer (`POST /v1/organizations/federation_issuers`), which registers an OIDC issuer that Anthropic will trust. For GitHub Actions, the example sets `issuer_url` to `https://token.actions.githubusercontent.com` and `name` to `github-actions`.

The `issuer_url` is compared with the `iss` claim of incoming JWTs and must match exactly. The `name` is a slug of lowercase letters, digits and hyphens, unique within the organization; reusing one returns 409. Amara authenticates with an OAuth access token scoped `org:admin`, not an Admin API key.